A `user.tool_confirmation` with `result: "allow"` approves a Claude Managed Agents custom tool call whose `evaluated_permission` is `"ask"`, but it supplies no output. The client still has to run the tool and follow up with a `user.custom_tool_result`. The confirmation is sent first and the result second. In this TypeScript code, `event` is the `agent.custom_tool_use` event and `callTool` is the developer's own function:

```typescript
await client.beta.sessions.events.send(session.id, {
  events: [{ type: "user.tool_confirmation", tool_use_id: event.id, result: "allow" }],
});
await client.beta.sessions.events.send(session.id, {
  events: [
    {
      type: "user.custom_tool_result",
      custom_tool_use_id: event.id,
      content: [{ type: "text", text: await callTool(event.name, event.input) }],
    },
  ],
});
```